A spreadsheet at a bike-share operator records which pipelines may reach Claude through which identity provider, and it has drifted from reality. The developer who inherited it wants the live entries for one provider and a way to retire a stale one.

Those entries are Workload Identity Federation (WIF) federation rules, each binding an issuer (a registered OIDC provider) to a service account. The Claude Admin API lists and archives them. With the Python SDK and an `org:admin` OAuth token:

```python
client = anthropic.Anthropic()

rules = client.organization.federation.rules.list(
    issuer_id="fdis_01ABCDEFabcdef0123456789XY"
)
for rule in rules:
    print(f"{rule.id}: {rule.name}")

rule = client.organization.federation.rules.archive("fdrl_01ABCDEFabcdef0123456789XY")
print(f"archived_at: {rule.archived_at}")
```

The `issuer_id` filter is optional and can be dropped. The list endpoint returns a page of rules plus the cursor for the next page, shaped as `{"data": [...], "next_page": "..."}`. The archive call is a soft delete and returns the rule, including its `archived_at` field.